**Troubleshooting: a RAG pipeline returns the wrong chunks**

The Claude Cookbook guide "Enhancing RAG with contextual retrieval" (September 13, 2024) pairs each of its retrieval techniques with a distinct weakness, which makes the symptom a useful starting point. Pass@k below is the rate at which the correct chunk is among the top k results on the guide's codebase dataset.

**Symptom: chunks lack meaning once separated from their document.**
This is the "isolated chunk" problem. Contextual embeddings address it by adding relevant context to each chunk before it is embedded.

**Symptom: queries that hinge on specific keywords fail.**
Embeddings can miss keyword-specific queries, and hybrid search with contextual BM25 catches them. The guide's summary table credits this approach with 86.43% Pass@5, 93.21% Pass@10 and 94.99% Pass@20. It suits a balanced production system because its 93% Pass@10 comes with no per-query costs. Plan for the operational side, since it depends on Elasticsearch infrastructure that needs maintenance.

**Symptom: the final top-k selection is not precise enough.**
Reranking applies more sophisticated relevance scoring to refine the selection. The guide's Python code fetches ten times as many candidates as it needs from the contextual vector database (`db`) and lets a Cohere client (`co`) pick the top k:

```python
semantic_results = db.search(query, k=k * 10)
documents = [
    f"{res['metadata']['original_content']}\n\nContext: {res['metadata']['contextualized_content']}"
    for res in semantic_results
]
rerank_response = co.rerank(
    model="rerank-english-v3.0", query=query, documents=documents, top_n=k
)
time.sleep(0.1)  # Rate limiting
```

The two size arguments differ on purpose: `k * 10` widens the candidate pool, and `top_n=k` narrows it again. The `time.sleep(0.1)` call follows every rerank request for rate limiting.